**Is it `max_tokens` or `maxTokens` in the Anthropic PHP SDK on Bedrock?**

*Going from the JSON examples to PHP and unsure how arguments are passed.*

Use `maxTokens`. `$client->messages->create` takes the named arguments `maxTokens`, `messages` and `model`, and the Amazon Bedrock client comes from `Bedrock\Client::fromEnvironment()`:

```php
<?php

use Anthropic\Bedrock;

$client = Bedrock\Client::fromEnvironment();

$message = $client->messages->create(
    maxTokens: 256,
    messages: [['role' => 'user', 'content' => 'Hello, world']],
    model: 'us.anthropic.claude-opus-4-6-v1',
);
```

The model's prefix picks the routing on `bedrock-runtime`: `us.` is US regional and needs a region it covers, such as `us-west-2`, while `global.` is global. Claude Opus 4.6 doesn't support API version `2026-10-21` on Bedrock, the latest SDK's default, so pin the SDK version you already use.